**My observability backend has an LLM view and a plain HTTP view. Will the spans from the Anthropic Python SDK show up properly in both?**

They carry what both views need. The OpenTelemetry span that the Anthropic Python SDK emits for a Messages API call has `gen_ai.operation.name=chat` and `gen_ai.provider.name=anthropic`. Those are markers from the OpenTelemetry GenAI semantic conventions, and backends use them to recognize an LLM call.

The same span also has standard HTTP client attributes: `http.request.method`, `http.route`, `http.response.status_code`, `url.full`, and the other `url.*` and `server.*` attributes. Generic HTTP dashboards can read these. A call to `client.messages.create()`, for instance, shows `http.request.method=POST` and `http.route=/v1/messages`.

SDK tracing is in beta, so span names and attributes can change between versions.